**Attaching files to a web form without the native file chooser**

Operating a native file dialog is a less dependable way to attach a file than assigning it straight to the page's `<input type="file">` element. Direct assignment depends on knowing exactly which element is meant, so Claude identifies it by a reference (a tag like `ref_12`) and never by pixel position. Files can be named through `document_ids`, through `paths`, or through the two together. In the Claude API's browser use tool (`browser_toolset_20260801`), this is the optional `file_upload` member, which stays off until enabled in `configs`.